Marta maintains a Rust helpdesk bot for a school district. When Claude asks to look up a ticket with a malformed ID, the MCP server refuses and her bot aborts the whole question. Teachers see an error and have to retype everything.

The Rust client in the Model Context Protocol "Build an MCP client" tutorial (docs version 2026-07-28) treats a rejected call as a mistake for the model to correct, not a reason to end the query. In the `Err(error)` arm of `session.call_tool(params).await`, it records a failed `tool_result`, the block that answers Claude's `tool_use` request, and moves on:

```rust
tool_results.push(json!({
    "type": "tool_result",
    "tool_use_id": id,
    "content": format!("Tool call {name} failed: {error}"),
    "is_error": true,
}));
continue;
```

With `is_error` set and the message in `content`, Claude can read what went wrong and try something else.